A consultant builds code-maintenance agents for three clients. One runs everything on AWS, another on Google Cloud, and the third on Azure, and each wants the agent to sign in with the cloud credentials that it already manages.

The Claude Agent SDK, for Python and TypeScript, supports authentication through third-party API providers as an alternative to an Anthropic API key. Each provider needs an environment variable plus that cloud's credentials:

| Provider | Environment variable | Credentials to configure |
|---|---|---|
| Amazon Bedrock | `CLAUDE_CODE_USE_BEDROCK=1` | AWS |
| Google Cloud's Agent Platform | `CLAUDE_CODE_USE_VERTEX=1` | Google Cloud |
| Microsoft Foundry | `CLAUDE_CODE_USE_FOUNDRY=1` | Azure |

For the Google Cloud client, the variable name says `VERTEX` even though the provider is called Agent Platform. The consultant sets it and then configures Google Cloud credentials. Each provider has a setup guide with the details. Claude Platform on AWS is also supported and uses its own variables.